**What have Circleback's customers said they get out of using it?**

Customers of Circleback, the Claude-based meeting intelligence platform, reported saving hours daily and redirecting that time to higher-impact work, according to Anthropic's case study. Co-founder Kevin Jacyna described the benefit in two parts, time and reassurance: "We're giving customers time back for high-leverage tasks, giving them peace of mind knowing that details from calls can be easily found and referenced." The case study also says that Circleback's platform has changed how customers approach meeting productivity and knowledge management. The time savings are as customers reported them.